Adspirer Search Ads is a Claude marketplace plugin that runs search campaigns on Google Ads and Microsoft Advertising (Bing Ads), and its listing credits it with three money-related jobs. It manages bids and bid strategies. It paces spend so that budgets land where the user wants them. It also shifts money toward what is converting.